**Q: Which models take `speed: "fast"` out of the box in self-hosted Claude Managed Agents? I figured any recent Opus, 4.6 and 4.8 included.**

Not every Opus model qualifies. When the inference provider is `anthropic` (the Claude API), or a model gateway using the `anthropic-messages` format, the server accepts fast mode by default for:

- Claude Fable 5.2
- Claude Opus 5.5
- Claude Opus 5

The two versions you mention behave differently from these and from each other. Claude Opus 4.6 takes the setting but runs at standard speed, so you gain nothing from it. For Claude Opus 4.8 the server refuses the setting, matching the Claude API.

Other providers and gateway formats have their own rules. Fast mode is off by default on `bedrock`, for example.